**On our Macs, Claude Desktop on 3P uses the proxy fine, but `pip` and `curl` in tasks seem to have none. We host the PAC file on an internal `http://` URL. Is that related?**

It may well be. Those commands run in the sandboxed shell, the isolated environment where the agent executes commands in a task. The shell evaluates the PAC (proxy auto-configuration) script itself, using its own downloaded copy. macOS can refuse that download when the address is plain `http://`, which leaves the shell with no proxy even though the app is proxied. Serve the PAC script over `https://` to resolve it. The app's logs name App Transport Security when this refusal is the cause.